A cloud engineer auditing agent-written infrastructure code wants a checklist of what should be there. For the Canopy project management app, that checklist is in `prompts/canopy/BUILD_PLAN.md` in Anthropic's archived repository anthropics/riv2025-long-horizon-coding-agent-demo. The plan says the agent must write an AWS CDK TypeScript stack as part of the generated code.

Six resources are required: a single-table DynamoDB table with GSIs (global secondary indexes), a Node.js 20 Lambda function bundled with esbuild, an API Gateway HTTP API with CORS configured for the frontend origin, an S3 bucket for static assets, a CloudFront distribution with SPA routing, and IAM roles with least-privilege policies.

The stack must also export four `CfnOutput` values: `ApiUrl` (the API Gateway endpoint URL), `FrontendBucketName` (the frontend's S3 bucket), `DistributionId` (the CloudFront distribution ID) and `DistributionDomain` (the CloudFront domain name).